Holding a client ID, a client secret and an account ID, a freelance developer needs the credential that lets her server talk to Zoom, and she is unsure how to shape the request.

The WebSocket example in the Zoom plugin's guide "Retrieve Meeting Details and Subscribe to Events" (anthropics/knowledge-work-plugins) obtains a Server-to-Server OAuth access token by POSTing to `https://zoom.us/oauth/token`. The body is form-encoded and carries `grant_type=account_credentials` and `account_id`. The Authorization header is Basic with the base64 encoding of `client_id:client_secret`, and the token comes back in the response's `access_token` field.

```javascript
const credentials = Buffer.from(
  `${process.env.ZOOM_CLIENT_ID}:${process.env.ZOOM_CLIENT_SECRET}`
).toString('base64');

const response = await axios.post(
  'https://zoom.us/oauth/token',
  new URLSearchParams({
    grant_type: 'account_credentials',
    account_id: process.env.ZOOM_ACCOUNT_ID
  }),
  {
    headers: {
      'Authorization': `Basic ${credentials}`,
      'Content-Type': 'application/x-www-form-urlencoded'
    }
  }
);

return response.data.access_token;
```

The example uses tokens from this function both for REST calls and for the WebSocket connection.